**Do guardrail tags break the prompt cache?**

Administrators who add input tags for an Amazon Bedrock guardrail may ask whether sessions lose their prompt cache reads or use more input tokens. Anthropic's testing found neither effect: cache reads carried over between consecutive prompts in a tagged session, and the input token count did not grow. The tags in question come from the Claude apps gateway's `input_tagging` key, set in a Bedrock upstream's `guardrail` block with Claude Code v2.1.316 or newer on the gateway server.